An editor at a community newsletter is checking a contributor's article that quotes several verses of the Quran. He plans to ask an AI tool about them, but an answer with no reference is useless to him, because he has to look at each verse himself before the issue goes out.

The Quran.ai plugin, listed in the Claude marketplace, makes two commitments that bear on his work. Its listing describes it as "citing every source and linking referenced ayahs." An ayah is a verse of the Quran. By that description, a response names the source of its material, and each ayah that it mentions comes with a link. The editor can follow the link to the verse and compare it with the article's quotation, then use the citation to see what an explanation rested on.